Weeks versus months is the gap between deploying a single agent and getting a multi-agent system right. A team under pressure to reach the market should therefore launch with single agents and plan how the system will evolve. A team running a multi-year strategic initiative should design for modular evolution from the beginning, giving its first agent interfaces that let more agents be added and keeping the user experience consistent while building room for backend architectural changes. Anthropic sets out both recommendations in its guide "Building Effective AI Agents."